**Must a server support every way of delivering?**

Anders leads a two-person team exposing a ticketing system over the Model Context Protocol (MCP). He wants agents to hear about new tickets but fears he must build scheduled checks, live streams and callbacks all at once.

The MCP Events extension (SEP-3415, created 2026-10-05, for protocol revision `2026-07-28` and later) has three delivery modes: poll, push and webhook. They are advertised per event type, and no single one is mandatory. An event type advertises any non-empty subset.

- Poll uses `events/poll` and is request/response.
- Push uses `events/stream`, a long-lived request that delivers events as notifications.
- Webhook uses `events/subscribe` to register an `https` callback URL.

Anders can ship his new-ticket event type with poll only, and offer push on another event type where holding a long-lived request suits his server.